**`git_commit_id` and `git_branch` in Bash tool parameters**

`git_commit_id` and `git_branch` are keys that Claude Code adds to the Bash tool's `tool_parameters` JSON string, on the OpenTelemetry event `claude_code.tool_result`, when a `git commit` command succeeds. They appear only with `OTEL_LOG_TOOL_DETAILS=1`. `git_commit_id` is the full commit SHA if the commit is the HEAD of the session's working directory; otherwise it is git's abbreviated SHA. `git_branch` names the branch that received the commit and is omitted on a detached HEAD.